After an update, Beatriz clones her agency's website repository and finds that the add-ons the project lists are no longer active. A colleague notices that one from his personal list wasn't fetched at launch either.

Claude Code 2.1.349 made two plugin changes that explain this. Interactive sessions stopped loading uninstalled plugins from a project's `enabledPlugins` setting when its `extraKnownMarketplaces`, the additional plugin marketplaces the project declares, are set up. Beatriz can install those plugins or run:

```
/reload-plugins
```

Her colleague met the second change. Startup stopped downloading a plugin from your own `enabledPlugins` in two cases: when only the project declares that plugin's marketplace, or when the project sets custom environment variables. His remedy is to run:

```
claude plugin install
```